`client.beta.messages.create` on an `AnthropicBedrock` client is how the Anthropic Python SDK sends a beta to Claude through InvokeModel, an API of Amazon Bedrock's `bedrock-runtime` endpoint. List the beta in `betas`, add that beta's own parameter, and the SDK moves the list into the request body. This example uses the compaction beta; swap its name and parameter for another beta.

```python
from anthropic import AnthropicBedrock

client = AnthropicBedrock(aws_region="us-west-2")

response = client.beta.messages.create(
    model="global.anthropic.claude-opus-4-6-v1",
    max_tokens=16000,
    betas=["compact-2026-09-04"],
    messages=[
        {"role": "user", "content": "Suggest a name for a hiking club."},
        {"role": "assistant", "content": "Ridge Walkers."},
        {"role": "user", "content": "Now suggest a slogan."},
    ],
    compaction={"type": "summarize"},
)
```

Models numbered 4.6 or lower need the last major SDK version before API version `2026-10-21`: `pip install -U "anthropic[bedrock]<2"`.